**Compatibility note: one structured outputs integration across Claude model generations**

A service that sends the same JSON schema to several Claude models needs to know what stays constant and what changes with the model version. Structured outputs, which constrains Claude's JSON responses and strict tool inputs to a schema, is a stable feature. It is offered on the Claude API, Amazon Bedrock (`bedrock-runtime` included), Claude Platform on AWS, Microsoft Foundry, and Claude Models on Google Cloud in both the Anthropic managed and Google managed forms. Supported models span several generations, including `claude-opus-5-6`, `claude-opus-5-5`, `claude-sonnet-4-6` and `claude-haiku-4-5-20251001`.

The version line that matters for debugging falls at Claude 5.5. On Claude 5.5 and earlier models, some problems have different causes. One example concerns enums, which are properties limited to a fixed list of values: on those models, a value can come back with different capitalization. When a bug report arrives, record the model ID first.

Schema complexity is another place where the advice depends on the version. A request may hit the complexity limits or return `Schema is too complex for compilation.` Three remedies apply, to be tried in this order:

1. Keep `strict: true` only on critical tools, those where a schema violation does real damage, and rely on Claude's natural adherence for simpler ones.
2. Flatten nested structures where possible, since deep nesting combined with optional fields compounds the complexity.
3. Divide a large set of strict tools among separate requests or subagents.

Claude 5.5 and earlier models add one more remedy, which is reducing the number of optional parameters. A valid schema that keeps failing should go to Anthropic support together with its definition.